A podcast network runs a small command-line status tool for its show-notes jobs, which go to Claude as Message Batches (groups of requests submitted together). The tool should print one screenful of batch IDs plus a marker for where the listing stopped, and fetch nothing further.

The page returned by a list call in the Anthropic Python SDK can be read directly. Its `data` attribute contains the items on that page, and `last_id` is the next page cursor, the marker for continuing the listing.

```python
from anthropic import Anthropic

client = Anthropic()
first_page = client.messages.batches.list(limit=20)

print(f"next page cursor: {first_page.last_id}")
for batch in first_page.data:
    print(batch.id)
```

Iterating `first_page.data` stays within the one page, whereas a `for` loop over the list call itself moves across all pages. With the async client, put `await` before `client.messages.batches.list(limit=20)`.